To change an agent after creating it, edit its file and re-run `ant apply`: the result is a new version of that same agent. This works because a lockfile maps each declaring file to the resource it produced. The docker-memory demo's README advises committing that lockfile in your own project, even though Anthropic's claude-quickstarts repository leaves it ignored, as each reader's resources are their own. The lockfile is `claude-lock.json`.